**Q: Who actually decides how much an agent can do under workload authorization grants: my server or the OAuth side?**

The authorization server, meaning the OAuth server that protects the MCP server, sets the limits. On a self-hosted Claude Managed Agents server, the default is that any caller holding a role can create agents and vaults. Creating those lets the caller choose the scope, so the scope picked on your side isn't the boundary.

That makes the width of each authorization server rule important. A rule covering more than a single agent admits other agents as well. Also keep in mind that anyone who can start or message an agent's sessions uses that agent's access. Workload authorization grants are in beta.